Whether an organization can read its Plugins' installation settings through Anthropic's API depends on what kind of organization it is. It must be a Claude Enterprise organization, and HIPAA readiness must not be enabled for it. A Claude Platform (Claude Console) organization does not qualify. These availability rules belong to the Plugins API as a whole, so they govern calls like `GET /v1/organizations/plugins/{plugin_id}/installation_settings`.